A product manager at a furniture retailer has a proposal on her desk to replace the company's one AI assistant with five that pass work among themselves, and she wants a way to judge it. Anthropic's article "Building multi-agent systems: When and how to use them" (January 23, 2026) offers one. A multi-agent system runs multiple LLM instances with separate conversation contexts, coordinated through code. The article concludes that such systems are "powerful, but not universally appropriate," noting that every additional agent is another potential point of failure and another set of prompts to maintain.

It lists three things to confirm before adding that complexity. Genuine constraints must exist that multiple agents solve. The decomposition, or division of work, must follow context, not problem type. Clear verification points must exist where subagents, the agents handling subtasks, can validate work without full context. She can test the proposal against each one.